# True or False: Waiting and Stopping in Claude Managed Agents Clients (Python)

**"A `session.status_idle` event means my loop can exit."**
False in one case. Inspect `event.stop_reason.type`. The value `"requires_action"` signals that the session is waiting for the client, so a loop that serves custom tools (tools the client runs) stays on the stream:

```python
elif event.type == "session.status_idle":
    if event.stop_reason.type != "requires_action":
        break
```

**"`timeout=(5, 60)` guarantees that my `requests` call returns within about a minute."**
False. The read timeout is counted per chunk and resets whenever a byte arrives. A response that keeps dribbling data can hold a hand-rolled poll loop forever.

**"Switching to `httpx.Timeout(120)` fixes that."**
False. It behaves the same way and places no cap on the whole call. For a firm wall-clock limit, compare `time.monotonic()` against a deadline at the loop level and bail out explicitly, or use `asyncio.wait_for()`.

**"The Anthropic SDK is the preferred way to receive session events."**
True. Use `client.beta.sessions.events`, in the SDK's beta namespace, in preference to raw `requests` or `httpx` calls.

**"Every custom tool call waits for something from my client."**
False. The `evaluated_permission` on the `agent.custom_tool_use` event settles it. With `"allow"`, the client runs the tool and returns its result. With `"ask"`, it sends a `user.tool_confirmation` and continues to the tool and result only on approval. When the call is denied, the server responds and the client does nothing.